**Q: We scaled our Claude apps gateway ECS service to three tasks. I re-ran `setup.sh` to ship a config change and now there's only one task. I assumed the script left scaling alone?**

It doesn't preserve the count by itself. When you re-run `setup.sh` from the `examples/gateway/aws` bundle on a service that is already deployed, the task count resets to 1 unless you tell the script what the count is. Set the `DESIRED_COUNT` variable to the service's task count before the re-run. For your three tasks, that means setting `DESIRED_COUNT` to 3.

Do this before every re-run against a deployed ECS Fargate service, using the number of tasks that the service has at that time.